**`CompactBeforeNextTurn` in Go: what argument, and any prerequisite?**

The argument is an `anthropic.BetaCompactionConfigUnionParam`, and an empty value is the basic form:

```go
runner.CompactBeforeNextTurn(anthropic.BetaCompactionConfigUnionParam{})
```

There is one prerequisite: put `anthropic.AnthropicBetaCompact2026_09_04` in `Betas`.

The method belongs to the tool runner in Anthropic's Go SDK (`BetaToolRunner`, beta), the helper that runs the Claude tool use loop automatically. Calling it replaces the run's conversation history with a summary, so you don't have to write your own summarizing step for a long run. Don't confuse its beta entry with `anthropic.AnthropicBetaInlineTools2026_09_15`, which is the one for changing tools mid-run through `AddTools(tool)` and `RemoveTools(tool)`.